Errors that appeared in late April 2026 on previously successful Claude API calls could have either of two causes. If all calls naming `claude-3-haiku-20240307` failed from April 20, 2026, the reason was the retirement of Claude Haiku 3. If calls to Claude Sonnet 4.5 or Claude Sonnet 4 failed from April 30, 2026 once they went past 200k tokens, the standard context window size, the reason was the retirement of the 1M token context window beta on those models.